# Design Note: The Boundaries of Health Features in Claude on Android

Health Connect is Android's centralized platform for health and fitness data. Claude on Android can read and analyze what it holds to help a user understand patterns, track progress toward goals, and visualize trends with native charts. Three boundaries shape the feature.

**Availability is narrower than for other Android app features.** Using Claude with Android apps is supported on every Claude plan, across native and third-party apps for messaging, email, calendar, alarms, timers, location services and maps. Health is one of two exceptions. It is in beta, and only Pro, Max and Ultra plans have it. The device needs Android 14 or later along with Health Connect, and access is currently limited to users in the US. The other exception is the location tool, which Team and Enterprise plan members can't access at this time. A Team plan member can therefore have Claude draft an email or set a timer, but has neither health features nor the location tool.

**Access goes in one direction.** Claude reads from Health Connect and cannot write or modify entries. A runner on a Max plan in the US, with Android 14, can ask Claude to chart recent fitness trends. The same runner cannot have Claude add a missing run to Health Connect or fix a wrong value there.

**Analysis is not medical guidance.** Claude is not a medical device and cannot provide medical guidance. A chart can show a pattern in the data, but users should always consult a licensed professional.